Even a simple "still working" reply gets a 404 in two spots of a shipyard maintenance assistant that uses threads: for an inspection tool unlocked partway through the chat, and right after a response that left an outside lookup open.

Both are expected on a message thread in the Claude Messages API. The `thread_not_found` error applies to running results (the async call is in progress) and late results (sent after the first answer) alike in these cases:

- The tool was defined by a `tool_addition` block, part of the beta mid-conversation tool changes.
- The result follows a response with an unfinished server tool call, MCP connector call, or run of Claude's code.

Recover by replaying the conversation from the app's copy in a new create request that includes the result. If most late results would fail this way, sending the conversation without `thread` avoids repeated replays.